The Claude Security plugin installs from the official Anthropic marketplace. In a terminal, run `claude`, then paste this at the Claude Code prompt:

```text
/plugin install claude-security@claude-plugins-official
```

A panel opens. Select **Install for you (user scope)** to have the plugin in all your projects. The message `Plugin is now active.` tells you it is ready to scan. You can also install the plugin in the VS Code extension or the desktop app.